An IT automation team is designing an agent that runs shell commands, edits configuration files, clicks through an old desktop program, looks things up online and keeps notes. Their Claude access is through Google Cloud, and the lead developer needs to know which building blocks are available there.

Claude Models on Google Cloud (Google managed) supports tool use, including these six tools:

- Bash tool
- Browser use tool
- Computer use tool
- Memory tool
- Text editor tool
- Web search tool

The team's plan lines up with the bash tool for commands, the text editor tool for files, the computer use tool for the desktop program, the web search tool for lookups and the memory tool for notes. The browser use tool is available too.

The design should avoid the server-side tools this offering doesn't support, which are code execution, web fetch and advisor. Programmatic tool calling and the MCP connector are also unsupported.